Three things must happen before any raw video can be captured from a Zoom meeting on Windows. The app initializes the Meeting SDK, it authenticates using a JWT token, and it joins the meeting. According to the raw video capture guide in the Zoom plugin for Claude, where these make up Step 1 of the workflow, a successful join is marked by the status `MEETING_STATUS_INMEETING`.